A finance analyst at a consulting firm needs to pull information from the sales team's customer records for a forecast. He wants to know which kinds of records he can have fetched for him.

In the Pipedrive connector for Claude, the retrieval tools are the ones whose names start with `get`. The marketplace listing shows thirteen:

```
getActivities, getActivity
getDeal, getDeals
getLeadConversionStatus
getNote, getNotes
getOrganization, getOrganizations
getPerson, getPersons
getStage, getStages
```

Six record types appear in both singular and plural form: activities, deals, notes, organisations, persons and stages, where a stage is a step in the sales pipeline such as Proposal Sent. The remaining tool, `getLeadConversionStatus`, concerns the status of converting a lead. Because the connector works with live Pipedrive data under his existing permissions, the analyst can ask Claude in plain language for the deals and stages his forecast needs.